Tired of requests to permit one more website, the sole IT person at a marketing agency plans to drop an asterisk into the permitted-hosts list and be done with it. He is thinking only of Claude reading web pages.

The entry reaches further than that. Chat in Claude Desktop on third-party (3P) uses `allowedEgressHosts` for web fetch and also for the advanced file analysis sandbox, the isolated local VM in which Claude runs code on attached files. With `"*"` in the list, network filtering in the sandbox is off, and commands can reach any host. Since commands run without an approval prompt by default, they could upload anything the sandbox can read and run what they download.

Listing specific hosts keeps the filtering on: a web request to a host that isn't allowed gets `403 Forbidden`. Sandbox network access requires Claude Desktop 2.42304.0 or later.